**Q: I've got a JWT for Zoom's Linux Meeting SDK. I assume I should join the meeting from an auth callback instead of right after the auth call. Is that the pattern?**

Yes, that is how the example in the Linux guide of the Zoom plugin for Claude does it. The code includes `auth_service_interface.h`, obtains an `IAuthService` with `CreateAuthService(&m_pAuthService)`, and registers a listener through `SetEvent`. It places the JWT in the `jwt_token` field of an `AuthContext` and calls `SDKAuth(param)`. The listener's authentication-complete callback calls `JoinMeeting()` on successful auth:

```cpp
#include "auth_service_interface.h"

IAuthService* m_pAuthService;

void OnAuthenticationComplete() {
    JoinMeeting();  // Called on successful auth
}

void AuthMeetingSDK() {
    CreateAuthService(&m_pAuthService);

    m_pAuthService->SetEvent(
        new AuthServiceEventListener(&OnAuthenticationComplete)
    );

    AuthContext param;
    param.jwt_token = token.c_str();  // Your JWT token
    m_pAuthService->SDKAuth(param);
}
```